Routing work, delegating between agents, having agents judge their own output, and keeping them safe were the parts etoro's engineers kept for themselves. Maintaining the agent loop was the part they gave up, after a first fleet built on an open-source framework showed where the hard work lay. "The engine is Anthropic's full-time job, and it improves every week," CEO Yoni Assia noted. The engine he meant, now at the center of every etoro agent, is Claude Code.